**Recipe: have Claude Opus 5.6 review and extend your prompt examples**

**Use it when** you have a couple of examples for a few-shot prompt (a prompt that steers Claude through samples of the desired output) and you want a stronger set. Claude can both judge the examples for relevance and diversity and generate new ones from the initial set.

**Ingredients:** the Anthropic Python SDK, the model ID `claude-opus-5-6`, and your starting examples.

```python
import anthropic

client = anthropic.Anthropic()

prompt = """<examples>
  <example>Fix off-by-one error in pagination</example>
  <example>Fix crash when the config file is empty</example>
</examples>

These are few-shot examples for a prompt that writes commit messages.
Evaluate them for relevance and diversity, then write three more based on them."""

message = client.messages.create(
    model="claude-opus-5-6",
    max_tokens=1024,
    system="You are a helpful coding assistant specializing in Python.",
    messages=[{"role": "user", "content": prompt}],
)

print(message.content)
```

**How the call is arranged.** The role sentence is the `system` argument of `client.messages.create`, and it stays outside the `messages` list, which holds the user turn. The reply is read from `message.content`.

**Checking the result.** Hold the combined set against three qualities:

1. *Relevant:* each sample closely mirrors the commits that your project really produces.
2. *Diverse:* the samples differ from one another and reach edge cases. The two starters above both begin with "Fix", so the additions should cover other kinds of change.
3. *Structured:* every sample has its own `<example>` tag and the group is wrapped in `<examples>`, which lets Claude distinguish them from instructions.

Two starters plus three additions make five, which falls within the recommended 3–5 examples.